**Which artifacts fall outside Anthropic's BAA?**

A published artifact page is not covered by Anthropic's Business Associate Agreement (BAA), and neither is an artifact in Code (local mode) or Cowork (local mode), the modes that run on a member's own computer. Their accessibility within a Claude Enterprise organization changes nothing about that. With HIPAA compliance activated and a BAA version accepted after 12/2/25, the covered feature is Artifacts (in chat).